**Q: Impact is hard to measure in absolute terms. As I understand it, the bio-research plugin's Optimization Function Selection skill says a rough comparison with other projects is still worth making. Is that so?**

Yes. The skill, from Anthropic's knowledge-work-plugins repository, states the principle as "Compare, Don't Absolute," and explains that even a rough comparison beats ignoring impact. Scientists are told to assess a project relative to other work instead of in absolute terms. A neighbouring principle, "Avoid Default State," tells them to work actively against irrelevance and non-use. The skill regards irrelevance as the default state of every new discovery and non-use as the default state of every new technology.